**Q: I have a written baseline for our Claude organization's settings, but no administrator Console login. Do I have to ask an admin for screenshots to verify it?**

No. The Compliance API's effective organization settings endpoint (`GET /v1/compliance/organizations/{org_uuid}/settings`) is meant for this kind of attestation, and it works without administrator Console access. You call it with a Compliance Access Key that has the `read:compliance_org_data` scope.

With the response, you can check these controls against your documented baseline:

- Retention windows
- Content redaction
- Single sign-on enforcement
- The IP allowlist
- Session-duration controls

Each call covers one organization linked under your parent organization, and the values are the enforced state.